A tech lead on a mobile team commits a setting to the repository and announces it at standup. A week later, nobody who pulled the commit sees any difference.

The file involved is Claude Code's shared project settings, `.claude/settings.json`, and some keys are ignored when they sit in a repository file. To check, she looks the key up in the All settings index and reads its scope. A scope other than `Any file` can explain the silence. A few of these keys can still be switched off from a repository file, and the Scope line of each such entry says so.

The `env` key has its own limit. Telemetry export variables placed there never take effect from the shared project file, with the exception of a few off values.